How long should an agent stay alive after Claude finishes a turn with slow work outstanding? One answer on the Claude Messages API is 30 minutes: if a call answered as `running` completes within that window, its late result is sent, and otherwise the program quits. It also quits when a turn ends with no work outstanding, and when a response stops for some other reason like `max_tokens`, which is never added to `messages`. These are the stopping rules of Anthropic's example Python async tool loop.